**Finding where the changed files went**

Jonas, a student, asked a Claude Code background session to add form validation to his course project. The session is busy editing, yet the files in his editor look untouched, and he has been searching his disk for the changes.

A session started with `claude --bg` or dispatched from agent view normally moves into an isolated git worktree under `.claude/worktrees/` before it edits anything, so the changes are there and not in his working copy. To learn the exact path, he attaches to the session, which opens its full conversation, and checks its working directory.

He can attach from the session's row in agent view, the research-preview screen opened with `claude agents`, or from the shell with the short ID printed at launch:

```bash
claude attach 7c5dcf5d
```